**Q: Can I model all download events as one struct and serialize every field, whatever the event?**

Not as is, because an entry may hold only the fields that its `type` declares. In the Claude API's browser use tool (`browser_toolset_20260801`), download events are entries in `state_changes`, inside the `browser_state` block your application returns. All of them have `download_id` and `url`; the extras vary:

| `type` | Optional fields |
| --- | --- |
| `download_started` | none |
| `download_completed` | `path`, `size_bytes` |
| `download_failed` | `error` |

`size_bytes` has to be a non-negative integer, and `error` holds the reason if the browser gives one. Serialize per type, then, and leave out values you lack. The line the API renders for Claude shows an optional value only if you sent it.